An export job that refetches a transcript only after `updated_at` changes can miss new messages in Claude Duet, where a session can grow without that timestamp moving. Periodic refetching addresses this. The Compliance API remote session endpoints, available only to Claude Enterprise organizations, return Claude Duet sessions in beta, and an exporter recognizes them by `product_surface` set to `claude_duet`.